A rooftop-window cleaning crew in Paris schedules jobs with a Python SDK script. On Claude Opus 5 it compelled the lookup with `tool_choice={"type": "tool", "name": "get_weather"}`, which returns a 400 error on Claude Opus 5.6. The rewritten request uses `auto`, turns on strict tool use, and names the tool in the message:

```python
client.messages.create(
    model="claude-opus-5-6",
    max_tokens=1024,
    tools=[{**tool, "strict": True} for tool in tools],
    tool_choice={"type": "auto"},
    messages=[
        {
            "role": "user",
            "content": "What is the weather in Paris? Use the get_weather tool.",
        }
    ],
)
```

The list comprehension marks every tool as strict, which is broader than real code should be. `strict: true` belongs only on custom tools whose `input_schema` fits the JSON Schema limitations. Claude Opus 5.6 might also skip the tool, so the script must cope with a response lacking a `tool_use` block.